# Code Review: A Markdown Splitter Applied to User Uploads

**Change under review.** This Python function creates chunks (retrievable pieces of text) for a RAG (Retrieval Augmented Generation) pipeline that supplies context to Claude on Google Cloud's Vertex AI. The pull request runs it on markdown files and also on user uploads, which include PDFs and plain text.

```python
import re

def chunk_by_section(document_text):
    pattern = r'\n## '
    return re.split(pattern, document_text)
```

**Comment 1: approved for markdown.** This is structure-based chunking, which splits along a document's natural organization, here the section headers. It performs very well when structure is guaranteed, and for consistently structured documents it gives the cleanest results.

**Comment 2: change requested for uploads.** The major limitation of the method is that plain text files, PDFs and user-uploaded documents might contain no clear structural markers. A text with no match for `\n## ` comes back from `re.split` as one piece.

**Comment 3: suggested alternative.** Sentence-based chunking often works well for mixed document types and is a good middle ground among the strategies:

```python
import re

def chunk_by_sentence(text, max_sentences_per_chunk=5, overlap_sentences=1):
    sentences = re.split(r'(?<=[.!?])\s+', text)
    chunks = []
    start_idx = 0
    while start_idx < len(sentences):
        end_idx = min(start_idx + max_sentences_per_chunk, len(sentences))
        current_chunk = sentences[start_idx:end_idx]
        chunks.append(' '.join(current_chunk))
        start_idx += max_sentences_per_chunk - overlap_sentences
        if start_idx < 0:
            start_idx = 0
    return chunks
```

The regular expression splits at whitespace that follows `.`, `!` or `?`, so headers are not needed. Each group of sentences is joined with spaces, and the start moves forward by `max_sentences_per_chunk - overlap_sentences`.